Hana is feeding Zoom meeting video into an image-analysis pipeline. For every incoming picture she needs its size, whether it is turned sideways, and the actual pixel bytes.

All three are on the frame object. In the Zoom Windows Meeting SDK, as shown in the raw video capture guide of the Zoom plugin in Anthropic's knowledge-work-plugins repository, each frame is a `YUVRawDataI420`, a YUV420 (I420) image stored as one brightness plane (Y) and two color planes (U and V). `GetStreamWidth()` and `GetStreamHeight()` return its dimensions. `GetRotation()` returns 0, 90, 180 or 270 degrees. `GetYBuffer()`, `GetUBuffer()` and `GetVBuffer()` point to the three planes.

```cpp
void ProcessFrame(YUVRawDataI420* data) {
    int width = data->GetStreamWidth();
    int height = data->GetStreamHeight();
    int rotation = data->GetRotation();
    const char* yBuffer = data->GetYBuffer();
    const char* uBuffer = data->GetUBuffer();
    const char* vBuffer = data->GetVBuffer();
}
```